How long Claude for M365 keeps a gateway credential depends on where it came from. One kind stays the same until an administrator replaces it, and that is a gateway token or API key the administrator configured. The other kind is requested again on every load of the add-in, after an unauthorized rejection from the gateway, and shortly ahead of any declared expiry, with retries at growing intervals while that request keeps failing. A gateway token refreshed on this schedule comes from a bootstrap endpoint.